An owner of a logistics firm's Claude Enterprise organization is preparing staff for the closing of standalone Claude Design (claude.ai/design) on December 14, 2026. He wants a short checklist so the company's shared brand styles are ready in Claude.

For Team and Enterprise owners, the first step is to check that artifacts and design systems are both turned on. Artifacts are what new designs, design systems, and slide decks are created as in Claude. On Enterprise plans, design systems are off by default, so he should confirm that setting rather than assume it.

The second step is setting a default design system, which helps the organization get the most out of artifacts. He chooses "View design systems" from the Claude Design menu on the Artifacts page, opens a design system's menu, and chooses "Set as default."